**Interview question with a model answer: filling in the `str_replace` branch**

*Prompt.* You are implementing Claude's text editor tool in Python (`text_editor_20250728`, for Claude 4 and later models on the Claude API). The handler starts like this:

```python
def handle_editor_tool(tool_call):
    input_params = tool_call.input
    command = input_params.get("command", "")
    file_path = input_params.get("path", "")
```

A `match command:` statement follows, with empty cases for `"view"`, `"str_replace"`, `"create"` and `"insert"`. A call from `claude-opus-5-6` targets `primes.py`, with `old_str` equal to `"    for num in range(2, limit + 1)"` and `new_str` equal to `"    for num in range(2, limit + 1):"`. What must happen before the file is written?

*Model answer.* I would work through the four responsibilities that come with offering this tool.

Security comes first, because the tool reaches the local filesystem. I would validate `file_path` so that directory traversal, a path leading outside the intended directories, is prevented. Validation extends to all inputs, to avoid unintended changes. For unique matching, I would confirm that `old_str`, indentation included, occurs at exactly one location in the file. For backup, I would save a copy first, since important files should always be backed up before edits are allowed. After that, my code adds the missing colon by making the replacement and returns the result to Claude.

*Follow-up.* Could you tighten the tool's input schema so that it only accepts safe paths?

*Model answer.* No. With other tools the developer supplies the input schema, but this one is built into Claude's model and can't be modified. The path check belongs in the application.